**Questions and answers: why Gumroad chose Claude 3.5 Sonnet**

*What is Gumroad?*
Gumroad is a remote-first, cooperative company whose e-commerce platform lets digital creators sell digital products straight to their audience. Sahil Lavingia founded it and is its CEO.

*Which model did Gumroad select, and on what grounds?*
According to Anthropic's customer case study, Gumroad chose Claude 3.5 Sonnet for three qualities in coding tasks: speed, accuracy, and versatility.

*How did the CEO describe the model?*
Lavingia said: "Claude 3.5 Sonnet is the only model fast and smart enough to assist in writing code more efficiently than a human engineer. It has virtually no hallucinations, which is important when writing code, and it's super fast." A hallucination is invented output that a model presents as fact. These statements are Lavingia's assessment.

*What mattered to people who were not engineers?*
Vatsal Kaushik, a member of Gumroad's customer support team, pointed to code navigation. He said Claude was quite accurate at finding the right files and sections of the codebase to edit. That saved a lot of time for support staff, who lack the contextual knowledge engineers have of an evolved codebase.

*Did the engineers accept the change immediately?*
Not all of them did. Some were initially reluctant to move to an Integrated Development Environment (a code-writing application) that supported Claude, though all of them later made the switch. Lavingia said, "There's no way to know how delicious something is without tasting it." He added that a little "Founder Mode" was needed, and that the full team of 30+ people was on board within no more than a couple of months.